The TypeScript SDK helpers for self-hosted Claude Managed Agents workers have the longest list of runtime dependencies among the SDKs: Node.js 22 or later, `unzip` and `tar` reachable on `PATH`, and `/bin/bash`. The Python and Go helpers extract archives with their standard libraries, so they skip `unzip` and `tar`. The shell requirement applies to all of them, and it is literal: bash must exist at `/bin/bash`, because the helpers do not search `PATH` for it.